The quote-build skill in Anthropic's Claude for Manufacturing plugin has Claude read the customer quote block alone and reject it if internal material is present. Grounds for rejection are any hours figure; a low, expected or high range; a rung, path or source of an hour; a cutting-data basis label (`plant_library`, `estimator_entered`, `fusion_default`); a variance; `probable_standard`; anything from `cost_down_proposals`; a rate value or a multiple of one; the word "margin" in any form; a description of the pricing rule used; or any customer's name but the addressee's. A rejected block is rewritten before anything is sent, not annotated. The full list is in `shared/secret-config.md`, under "The outbound document check".